To report on a single Zoom meeting, a developer chooses between two REST API paths, as documented in the Reports reference of the Zoom plugin for Claude, a partner-built plugin in the anthropics/knowledge-work-plugins repository. For the people who took part, the request is `GET /report/meetings/{meetingId}/participants`, which is named the Meeting Participants Report. For the details of the meeting itself, the shorter request `GET /report/meetings/{meetingId}` applies, and its name is the Meeting Details Report.